Before forming a theory about a merge-queue failure, a triager should see what past incidents already taught and how much evidence backs each pattern. Anthropic's On-Call Kit builds both habits into its fictional worked example `skills/triage/references/merge-queue.md`. Its Known causes part sends the reader to `lessons.md` entries carrying the `#merge-queue` tag first. Its correlation table attaches a sighting count and invented incident IDs to each row, ranging from three sightings down to a single one marked "unverified."